**I copied module and option names from the Zoom plugin's Rivet runbook. I assume those are stable enough to ship without checking?**

That assumption is not safe. The Rivet SDK 5-Minute Preflight Runbook, part of the partner-built Zoom plugin in Anthropic's `anthropics/knowledge-work-plugins` repository, carries its own warning that SDK and API names can drift by version. It tells developers to validate names against the changelog and TypeDoc before release.

In practice, a name such as `webhooksSecretToken` or `stateStore` that appears in the runbook should be compared with the changelog and TypeDoc for `@zoom/rivet`, Zoom's package for server-side Node.js integrations, before the code goes out.